Installation settings, a resource of the Claude Enterprise Plugins API, determine who can use a plugin that the organization owns. The `GET` endpoint reads the current settings. On the path ending in `{target}`, `POST` sets a setting and `DELETE` removes it, either for the whole organization or for a single group.

```
GET    /v1/organizations/plugins/{plugin_id}/installation_settings
POST   /v1/organizations/plugins/{plugin_id}/installation_settings/{target}
DELETE /v1/organizations/plugins/{plugin_id}/installation_settings/{target}
```